**Scripting limit reviews across forty teams**

Priyanka runs IT operations at a logistics company on Claude Enterprise. Every Monday she clicks through dozens of teams to see who is close to a spending cap, and requests for more usage pile up faster than she can approve them.

The Admin API is built for organizations managing limits across many groups, because it moves these cost-control chores into scripts. It reads every member's effective limit and month-to-date spend, so her script can flag people near their limits and surface usage that is changing rapidly. It also sets or clears per-user overrides, which lets her automate reviews of increase requests.

Some settings stay out of the API's reach. Group limits, seat-type limits, org-level limits, and pooled group budgets are still configured in Organization settings, so Priyanka keeps making those changes there.